Engineers at a smart thermostat company ask their firmware assistant how a long test run is going, but Claude has heard nothing since the run started.

An async tool call on the Claude API can carry output before the work ends. The application sends a late result, which is a further `tool_result` with the call's `tool_use_id`, and sets `"status": "running"`:

```json
{
  "type": "tool_result",
  "tool_use_id": "toolu_01",
  "content": "Job 12: 120 of 228 tests done so far. FAILED test_login",
  "status": "running"
}
```

Claude now has the early failure while the remaining tests continue. Such a progress update has a price: one request plus one response from Claude. The assistant therefore shouldn't forward each test as it finishes. It gathers whatever arrives between requests and sends it as a single block.